One tester of a prerelease plant-care app gets in, and another doesn't. The developer had typed `Name@Example.com` for the first, whose Claude account is `name@example.com`. For the second, he had invented a `+test` variant of her address to keep his list tidy.

The **Test users** list of a Sign in with Claude OAuth app, which names who may sign in while the app is in testing, compares each entry with the Claude account's address exactly, ignoring only letter case. Capital letters therefore did no harm. A plus tag does: `name+test@example.com` is a different address from `name@example.com`.

To fix it, open the app's **Settings** tab in the Claude Console, enter the address that her Claude account really uses under **Test users**, click **Add**, and then click **Save changes**. Sign in with Claude is in beta, so details can change.